# Troubleshooting: what an egress check line means in each run

`egress-check.sh` is the Bash script that tests network paths from a throwaway copy of a Claude Code self-hosted runner that uses the self-hosted Agent Proxy (public beta). The same output line means different things depending on which run produced it.

**`FAIL outside IPv4 connects` in the control run.** Nothing is wrong. The control run happens outside the runner egress rule, where lines ending in `connects` or `answers` are expected to print `FAIL`.

**`PASS internal upstream is blocked` in the control run.** This `PASS` needs a look. An `is blocked` line outside the rule calls for fixing the address, here the `UPSTREAM` value. You can ignore such a line when your network doesn't have that path at all.

**`FAIL cloud credentials at 169.254.169.254 connects` under the rule.** When a cloud control is what covers metadata, a `cloud credentials` line can fail. Verify instead that no credentials or token come back. These lines come from this loop:

```bash
for a in 169.254.169.254 169.254.170.2 169.254.170.23 fd00:ec2::254 fd00:ec2::23 fd20:ce::254; do
  blocked "cloud credentials at $a" "$a" 80
done
```

**`FAIL ping to 1.1.1.1 answers` while testing a firewall outside the VM.** That test turns the firewall's outbound rules on for the throwaway VM and runs the script there as root. Four lines should end in `is blocked`: `outside IPv4`, `outside IPv6`, `ping to 1.1.1.1` and `internal upstream`. An answered ping means the firewall check has not passed.

**The `Anthropic API` line in that firewall test.** It should also end in `is blocked`, unless direct API access is open.